**The ffmpeg command that combines Zoom raw video and audio**

This ffmpeg command, from the Zoom plugin's Linux Meeting SDK guide, merges a raw YUV video file and a raw PCM audio file into a single MP4. Each input is preceded by its own format flags, because raw files have no headers. The output options are `-c:v libx264`, `-c:a aac` and `-shortest`.

```bash
ffmpeg -video_size 640x360 -pixel_format yuv420p -f rawvideo -i video.yuv \
       -f s16le -ar 32000 -ac 1 -i audio.pcm \
       -c:v libx264 -c:a aac -shortest output.mp4
```